**Q: Our CI load test for an MCP server fails on a fixed p99 limit, and I keep editing that number whenever the server changes. Is there a way to just check that we didn't get slower?**

**A:** Use the baseline comparison in the MCP Inspector's load testing. You save the summary of one run, for example on a release, and pass that file to later runs with `--load-baseline`. The gate then becomes "no worse than last time". An absolute threshold such as `--load-max-p99 250` has to be picked by someone, then re-picked as the server changes, which is the chore you describe. Add `--load-max-regression` to set how much worse a figure may get before the run fails, because without that flag the comparison only reports.